**Q: Surely a Security posture attestation is just a pass/fail flag on a control?**

It holds more than that. An attestation, made on the Security posture page in claude.ai, records how your organization stands on a security control, and its value is one of three: Completed, Accepted risk, or Failed. Alongside the value, the stored fields include the control itself, when the attestation was made, any end date, and the account of the person who attested. In some cases the fields also include a copy of the current value of an automatic or information-only control, taken when the person attested. Separately from these fields, Anthropic stores the attestation's comment, which is the written answer saved with it.